**Our service is moving from my dev machine to a production server that has an identity provider. I planned to run `ant auth login` there once and leave it. Good idea?**

Change that plan. Signing in through `ant`, the Claude API's command-line tool, is the recommendation for local development, and it works by opening a browser. For code that calls the Claude API from a server with an identity provider, set up Workload Identity Federation instead. The same guidance covers CI, so if you add automated builds or tests that call Claude, configure those with Workload Identity Federation as well. You can keep using `ant auth login` on your own machine while you develop.